Fallback credit covers all three models that can take over a request refused by Claude Opus 5.6: Claude Opus 5.5, Claude Opus 5, and Claude Opus 4.8. It is meant for the case where the developer writes the retry, as opposed to relying on server-side fallback, the separate beta feature that retries a refused request on another model. A refused request is one that a safety classifier declined, returned with `stop_reason: "refusal"`. Fallback credit is itself in beta.